**Where ASM schemas live and how they are arranged**

The Allotrope Simple Model (ASM) is a JSON-based standard for representing laboratory instrument data with semantic consistency. Anthropic's bio-research plugin, kept in the GitHub repository anthropics/knowledge-work-plugins, includes a skill called instrument-data-to-allotrope, and that skill carries a reference document titled ASM Schema Overview. According to that overview, the official ASM JSON schemas are hosted on GitLab, at https://gitlab.com/allotrope-public/asm/-/tree/main/json-schemas/adm.

Inside `json-schemas/adm/`, the path to a schema follows a regular pattern. The first level is a folder named for the measurement technique. Below it comes `REC`, then a year and a month. The file itself repeats the technique name and ends in `.schema.json`. The overview draws the layout this way:

```
json-schemas/adm/
├── cell-counting/
│   └── REC/2024/09/
│       └── cell-counting.schema.json
├── spectrophotometry/
│   └── REC/2024/06/
│       └── spectrophotometry.schema.json
├── plate-reader/
│   └── REC/2024/06/
│       └── plate-reader.schema.json
└── ...
```

The date folders are not the same for every technique. The cell-counting schema shown sits under `2024/09`, while the spectrophotometry and plate-reader schemas both sit under `2024/06`.

Locating the schema is one part of a conversion; the instrument data itself raises further problems. The overview groups them into three common issues that come up when instrument data is converted to ASM. Missing fields arise because an export may not contain everything ASM defines. Unit variations arise because instruments may write units in different formats. Date formats are the third issue listed.